Claude Platform on AWS and Amazon Bedrock are two separate ways to reach Claude, and they differ on two points.

| | Claude Platform on AWS | Amazon Bedrock |
| :-- | :-- | :-- |
| ID for Claude Opus 5.6 | `claude-opus-5-6` | `global.anthropic.claude-opus-5-6` |
| Lifecycle | Anthropic's first-party model lifecycle | Dates set by Bedrock |

Claude Platform on AWS takes Claude API model IDs, not Bedrock-style ones. Where the Claude API has an alias, it uses the dateless form.